The `basename` functions, `os.path.basename()` in Python and `path.basename()` in TypeScript, reduce a path to its final component. Always apply one of them to each filename before writing a file downloaded from the Claude API code execution tool to disk. The step prevents path traversal attacks, in which a crafted name points outside the intended folder. Save the files in a dedicated output directory.

```python
import os

OUTPUT_DIR = "claude_outputs"

def save_download(filename: str, data: bytes) -> None:
    os.makedirs(OUTPUT_DIR, exist_ok=True)
    safe_name = os.path.basename(filename)
    with open(os.path.join(OUTPUT_DIR, safe_name), "wb") as f:
        f.write(data)
```